**A successful count that hides a lost block**

A 200 from a token count does not prove that earlier reasoning survived. On Claude Fable 5.1 and other preserved-thinking models, where each thinking block must match the conversation that produced it, a mismatched block can simply be excluded from the total. That is how `/v1/messages/count_tokens` on the Claude API behaves in `drop_block` mode. Switching to `error` mode exposes the break and its location through a 400. Learning how many blocks were lost needs `input_transformations`, a field the counting endpoint never includes.